**Got the first page of invites. What do I send to get the next one, and can I go back?**

Both directions work, using IDs from the response you already have. With List Invites (`GET /v1/organizations/invites`, in the Claude API's beta organization API), take `last_id`, the last ID in the `data` list, and pass it as the `after_id` query parameter to get the next page. To go back, take `first_id`, the first ID in `data`, and pass it as `before_id`.

```
GET /v1/organizations/invites?after_id=<last_id>
GET /v1/organizations/invites?before_id=<first_id>
```

The response's `has_more` boolean tells you whether further results exist in the direction you requested.